A backend developer could not travel to Anthropic's developer gathering in San Francisco in 2026, and her colleagues who did go came back talking about the talks they had seen. She wants to know whether she missed those talks for good or whether she can still watch them on her own time.

She can. The event was Code w/ Claude 2026 San Francisco, and its sessions were recorded and are ready to replay. The recordings cover three kinds of material: keynotes, demos, and conversations with the teams behind Claude. Because the sessions were captured at the event itself, she does not need to have been in the room to hear them. She can look for the Code w/ Claude pages on claude.com, which present the recordings, and replay the keynotes, demos, and team conversations from there.